**Q: Which Claude models get the web fetch tool, and is every version of it eligible for zero data retention?**

Web fetch, which retrieves webpage and PDF content, is available on every model. It is eligible for zero data retention (ZDR), with restrictions that apply to Covered Models, but the tool version matters.

By default, `web_fetch_20260209` and later versions are not eligible for Legacy ZDR or EFS ZDR. The reason is dynamic filtering, in which Claude writes and runs code to filter fetched content before it reaches the context window. You turn dynamic filtering off by setting `"allowed_callers": ["direct"]` on the tool:

```json
{
  "type": "web_fetch_20260318",
  "name": "web_fetch",
  "allowed_callers": ["direct"]
}
```

Separately, website publishers might retain request data, such as fetched URLs and request metadata, under their own policies.